The swap step of on-demand compaction, where an application puts the returned `compaction` block in place of the summarized messages, has two mistakes that can pass without an error from the Claude API. If the block is left out of a later request, Claude gets no summary. If summarized messages stay in `messages` after the block, the API sends them to Claude again. On-demand compaction is a beta feature that uses the `compact-2026-09-04` header.